Solo developer Rafael has blocked out a week to write a search engine that lets his agent find the right tool among several hundred. Before starting, he should check whether his model provider already does this.

Some providers offer built-in tool search, and both OpenAI and Anthropic support it natively. For any other provider, Rafael should check its documentation for an equivalent. When a platform's tool search is available, a developer of a Model Context Protocol (MCP) host, the application linking a model to MCP servers, may prefer it over a custom implementation of progressive discovery (loading tool definitions only as needed). Building his own makes sense in two cases: the provider doesn't offer tool search, or he needs specialized retrieval logic such as domain-specific ranking or access-control filtering. If his provider has it and ordinary search is enough, Rafael can leave the custom engine unwritten.